An operations lead at a wealth advisory office keeps a list of every add-on the team installs, noting what each one contains and where its calculations run. A colleague has asked to add a portfolio toolkit from the Claude marketplace, and the lead needs those two details before filling in the entry.

For Pyvar Portfolio Analytics the entry is short. The plugin includes a single skill, and its name is `pyvar-portfolio-analytics`. That skill runs pyvar's 50 portfolio-analytics functions, and it runs them on the live pyvar.com API. The lead can therefore record one component, a skill, and one service that it calls, the pyvar.com API. The functions that the skill reaches include optimisation methods, Sharpe, Sortino and drawdown measures, Brinson attribution and Fama-French factor models.